**Our geo-lookup step chokes on Compliance API entries where `user_agent` is `UNKNOWN`. Is the data corrupt?**

Those are deliberate placeholders. When an account-level activity (one belonging to a member's account, with a `null` `organization_id`) was recorded for a member on a domain you have not verified, the Activity Feed substitutes these values:

| Field | Placeholder |
| --- | --- |
| `ip_address` | `0.0.0.0` |
| `user_agent` | `UNKNOWN` |
| each `previous_value` and `current_value` in `claude_user_settings_updated` | `null` |

Have the lookup skip such rows. Verifying the domain restores most of these details, not necessarily all. Check your sign-in setup first: when the parent organization requires SSO, a newly verified domain requires SSO too, and anyone absent from your identity provider cannot sign in.